**What is the Military and Veteran Family Assistant in the Claude marketplace?**

Military and Veteran Family Assistant is a connector, meaning an add-on that supplies Claude with outside information, and it is listed in the Claude marketplace with an "Add to Claude" button. Its listing describes it as "An assistant to help military and veteran families find and access resources." What it contributes is a reviewed list of programs for military and veteran families, which Claude can draw on when someone from such a family asks for help. The connector is currently in pilot and was built in partnership with Blue Star Families.